### Why a host's settings may be ignored by default

A host process that embeds Claude Code, like an IDE extension or the Agent SDK, may find that the managed settings it passes don't take effect on a machine where an admin source provides the policy. Claude Code is allowed to skip them in that situation unless told otherwise, because the managed key `parentSettingsBehavior` defaults to `"first-wins"`. Claude Desktop Code tab sessions governed by a gateway's `code` settings are different: there an unset `parentSettingsBehavior` behaves as `"merge"`.